**Q: In a Claude Code rule, `paths: "src/**/*"` is relative to what? The rule file? Wherever I launched?**

Each pattern is relative to the rule's base directory, and which directory that is depends on the kind of rule.

For a project rule, the base is the directory that contains the rule's `.claude` folder. A rule at `your-project/.claude/rules/testing.md` therefore resolves `src/**/*` against `your-project/`, and it covers the files under `your-project/src/`.

For a user-level rule, one of your personal rules in `~/.claude/rules/` that apply to every project on your machine, the base is the session's primary working directory. In that case `src/**/*` refers to the `src/` folder under the session's primary working directory, not to anything under your home `.claude` folder.